Yesterday Tomasz set up keyless Claude API access for a nightly data job, and the setup call returned success. Tonight the job's attempt to trade its identity token for an access token in the analytics workspace was rejected.

The likely gap is workspace membership. Creating a federation rule with the beta endpoint `POST /v1/organizations/federation_rules` does not check whether the target service account belongs to the workspace. The check comes at token exchange, which resolves one enabled workspace per call and is rejected unless the service account is a member of that workspace. A service account is implicitly a member of the default workspace, so a test there would have passed. Tomasz needs to make the service account a member of the analytics workspace.

The check applies to rules enabled through `workspace_ids` or `applies_to_all_workspaces`. Rules carrying only the legacy `workspace_id` binding do not enforce it.